**Single-item paths in the Claude Skills API**

`/v1/skills/{skill_id}` and `/v1/skills/{skill_id}/versions/{version}` each address exactly one object in the Claude Skills API: a skill in the first case, one version of that skill in the second. Both accept `GET` and `DELETE`.

```
GET    /v1/skills/{skill_id}                       GetSkill
DELETE /v1/skills/{skill_id}                       DeleteSkill
GET    /v1/skills/{skill_id}/versions/{version}    GetVersion
DELETE /v1/skills/{skill_id}/versions/{version}    DeleteVersion
```

The Skills API is no longer in beta, so none of these four requests needs an `anthropic-beta` header.